# Review comments: a Claude API chat service that edits its prompt mid-conversation

The proposed change lets a chat service built on the Claude API alter its instructions and tools while a conversation is under way. The service relies on prompt caching, which reuses a cached prompt prefix from a recent request.

**Comment 1: keep the caching setup.** The service uses automatic caching, meaning a single top-level `cache_control` field. The breakpoint sits on the last cacheable block and advances as the conversation gets longer, which suits a chat.

**Comment 2: rewriting the system prompt.** When a user moves to the billing flow, the change rewrites the top-level system prompt. Please use a mid-conversation system message. It adds the instruction partway through and leaves both the top-level system prompt and the cached prefix before it unchanged.

**Comment 3: editing the tools array.** The refund tool is inserted into the tools array and later removed. Mid-conversation tool changes do this job: they offer or withdraw tools partway through with no edit to the array, so the cached prefix stays valid.

**Comment 4: deleting one-turn reminders.** The change adds a reminder for a single reply and then strips it from the history. A turn-scoped system message is made for this. It is a mid-conversation system message that applies only until the next user message. After that it remains in the history, renders nothing and costs no input tokens, so the deletion step can go.

**Comment 5: verification.** After revising, check any remaining misses with cache diagnostics. That feature explains a miss by comparing a request with the one before it and reporting where the prompt prefix changed.